**The `?t=` suffix on action template imports**

Template paths in the email-agent demo (anthropics/claude-agent-sdk-demos, Actions Specification v2) are imported with a `?t=` query string whose value is `Date.now()`, so the import specifier carries the time of the load. Templates are imported dynamically at runtime rather than through static import statements, and this applies every time one is loaded. The TypeScript expression is ``await import(`${filePath}?t=${Date.now()}`)``, where `filePath` is the template's location in the actions directory. It appears in `ActionsManager.loadTemplate()`, the private method that loads a single one-click action template.